The DXC Technology case study published by Anthropic explains why claims backlogs are costly for insurers. Claims that take longer to settle cost more, even after adjusting for the type of claim. The case study names only two reasons customers leave a carrier at all: a mishandled claim, or a price increase of more than 10% in a year. It also notes that property and casualty carriers run 1% margins over the long term.